**Our monitoring alerts and a few cron scripts reference `cma-onprem`. Is that name still valid once self-hosted Claude Managed Agents is on 0.20.0? We're on an older release, 0.14.0.**

The name changed. Releases of self-hosted Claude Managed Agents after 0.15.0 use `cma-server` where 0.15.0 and earlier used `cma-onprem`, so a jump from 0.14.0 crosses the rename. Search your scripts, your imports, and your alerts for anything that names a command or an SDK helper package, and update each one as part of the upgrade.

Kubernetes object names are a separate matter. If your server's Deployment is called `cma-onprem`, you set `earlierNames` to `true` in the server values file, and your commands then use the earlier object names.